Files and message batch results can end up out of reach on Claude Platform: still stored, but impossible for you to download or delete. That is their state once the workspace holding them has been archived, a step that also halts every request through the workspace and has no undo. Retrieve what you want to keep and delete what must be erased first, for example when archiving so that an attached user profile can be deleted.